`/claude-api` is a command that you can type in Claude Code to have it migrate your code to a newer Claude model. The words after the command state the task in plain language. The following example asks Claude Code to move the current project to the latest Claude Opus model:

```text
/claude-api migrate this project to the latest Claude Opus model
```